**Rolling back a pilot**

Dmitri piloted provider-backed sign-in for the engineering wiki connector, and engineers who had signed in by hand were moved to the accounts that the company's identity provider named. He ended the pilot, but minutes later a tester reports that she is still on the provider's account.

The reversal isn't immediate. In Claude Desktop 20.24353.0 or later, **Auto-connect with your identity provider** (`oauth.enterpriseManaged`) moves a user who signed in to a managed MCP server with a click to the account that the identity provider names. If an administrator turns the switch off again, that user goes back to their own account when the access token expires or the app restarts.

Dmitri can tell the tester to restart Claude Desktop, or to wait for the current access token to expire.